Picking a winner on one good eval score does not finish a search for a cheaper Claude configuration. On a frontier-hard eval, a measured program selected a configuration after it drew 11 of 20. Repeating that exact setup three more times produced 11, then 6, then 11, which broke a stability condition the program had committed to beforehand. Its headline had to come from those later runs instead of the round that made the pick. These fresh, pre-registered repeats are the search's confirm stage.